Podcast post-production involves more than clicking. A producer's automation exports episodes from a desktop audio editor, but it also has to rename the exported files and fix a show-notes file, and doing that through a file manager window is clumsy.

On the Messages API, declare the bash tool and the text editor tool next to the computer use toolset (`computer_toolset_20260801`), which supplies screenshots and mouse and keyboard control. Claude Opus 5.6 typically uses those two tools alongside computer use. This Python request lists all three and needs no beta header; swap the sample prompt for the export task:

```python
client = anthropic.Anthropic()

response = client.messages.create(
    model="claude-opus-5-6",
    max_tokens=1024,
    tools=[
        {"type": "computer_toolset_20260801"},
        {"type": "text_editor_20250728", "name": "str_replace_based_edit_tool"},
        {"type": "bash_20250124", "name": "bash"},
    ],
    messages=[{"role": "user", "content": "Save a picture of a cat to my desktop."}],
)
```